Traffic to a homework-help site doubled one weekend, and the operator suspects someone is using its Claude-powered chat for something other than homework. The app runs on Amazon Bedrock and keeps only request counts, so there is nothing to read back.

Bedrock's invocation logging service fills that gap by logging the prompts and completions associated with your usage. With it enabled, the operator can look at what was asked and what Claude answered. Anthropic recommends logging activity on at least a 30-day rolling basis, both to understand the activity and to investigate any potential misuse. Thirty days is the recommended minimum, so a longer window also meets it. Turning the service on does not give AWS or Anthropic any access to your content.